The read budget and the change budget are the two rate limits of the Claude Tag API, a beta for Claude Enterprise organizations only. Reads cover every `GET`, with a burst of 120 and a refill of 2 per second. Changes cover every `POST` and `DELETE`, with a burst of 60 and a refill of 1 per second. Both budgets belong to the organization, are shared by all of its keys, and are separate from its other Admin API limits. Reaching either limit returns `429 Too Many Requests`.